A month after deploying a script that vets Claude Code's file writes, Yuki's manager asks whether it has ever stopped anything. The script is a hook from the Enterprise Admin Console, running on Claude Code 2.1.336 or later.

Yuki queries her organization's OpenTelemetry collector for `claude_code.hook_execution_complete`, which shows that Claude Code ran the hooks for an event. It carries `hook_event`, `hook_name`, `num_success`, `num_blocking` and `num_non_blocking_error`. `hook_name` holds the event and the tool, such as `PreToolUse:Write`.

She keeps the records whose `hook_event` is her hook's event, then totals each of the three counts for each `host.name`. The counts arrive as text, so she converts them to numbers first. They cover every hook for the event together, and `num_blocking` also includes a hook that didn't run when `onFailure` is `block`.